"Ship faster," "Create designs," "Improved design to code," and "Manage payments" were the four labels Anthropic gave its example uses of Claude with connected tools on July 14, 2025. The first meant converting Claude discussions into organized roadmaps in Notion, and the second meant making Canva social media posts from creative briefs. The third covered producing production-ready code from Figma files, and the fourth covered accessing customer data and payment information in Stripe. All four examples came from the announcement of the Claude connectors directory.